Every button in an apartment maintenance portal became its own agent operation: open a ticket, assign it, close it. The list keeps growing, and the entries read almost alike.

The recommended practice for custom tools in Claude Managed Agents (beta), the operations you define and run yourself, is to consolidate related operations. Just as `create_pr`, `review_pr`, and `merge_pr` fit into a single tool with an `action` parameter, the ticket operations can share one definition. Fewer, more capable tools reduce selection ambiguity and give Claude, here `claude-sonnet-5-6`, a tool surface that is easier to navigate.

```json
{
  "type": "custom",
  "name": "ticket_manage",
  "description": "Opens, assigns, or closes a maintenance ticket. Use it for any change to a ticket, and not for rent questions. The action parameter selects the operation. Each call changes one ticket.",
  "input_schema": {
    "type": "object",
    "properties": {
      "action": {"type": "string", "description": "open, assign, or close"},
      "unit": {"type": "string", "description": "Apartment number"}
    },
    "required": ["action", "unit"]
  }
}
```

The portal's code branches on `action` when it runs the request.